**Q: Comps-analysis skill: how are the median and quartile rows set apart from the companies?**

With a single blank row. In the comps-analysis skill from Anthropic's financial-services repository, the optional Excel formatting checklist calls for one blank row of separation between the company data and the statistics rows, meaning rows such as Median, 75th percentile and 25th percentile. The checklist also says not to add separate "SECTOR STATISTICS" or "VALUATION STATISTICS" header rows. In practice, the last peer company is followed by one empty row, and the statistics begin directly below it with no extra banner. As with the rest of that checklist, the layout can be adapted to user preferences.